**How do gateway pods on GKE get Google credentials?**

*I'm new to GKE. Workload Identity is on and I have the `claude-gateway` Google service account, but how do my Claude apps gateway pods actually act as it?*

You bind the Google service account to a Kubernetes service account, and pods running under that account inherit its credentials. In the Google Cloud example (a working example, not a supported production deployment), you create the namespace `claude-gateway` and the Kubernetes service account `gateway`, grant `roles/iam.workloadIdentityUser`, and add an annotation. `$PROJECT_ID` is your project.

```bash
kubectl create namespace claude-gateway
kubectl create serviceaccount gateway -n claude-gateway

gcloud iam service-accounts add-iam-policy-binding \
  "claude-gateway@${PROJECT_ID}.iam.gserviceaccount.com" \
  --role roles/iam.workloadIdentityUser \
  --member "serviceAccount:${PROJECT_ID}.svc.id.goog[claude-gateway/gateway]"

kubectl annotate serviceaccount gateway -n claude-gateway \
  iam.gke.io/gcp-service-account="claude-gateway@${PROJECT_ID}.iam.gserviceaccount.com"
```

The member string names the namespace and then the Kubernetes service account. The gateway Deployment then uses `serviceAccountName: gateway`.